Task budgets require the beta header `task-budgets-2026-03-13`, and the feature has beta status everywhere it is offered. Those places are the first-party Claude API, Claude Platform on AWS (which Anthropic operates), Google Cloud Vertex AI and Microsoft Foundry. Amazon Bedrock is the one platform of the five with no support, so code written for Bedrock needs the first-party Claude API or a different approach.